Error handlers written for the `anthropic` Python SDK 0.x mostly survive the move to 1.x untouched, because the request and response attached to exceptions expose identical attributes. What changed is their class: they now come from `httpx2`, the maintained fork of `httpx`. A handler annotated with `httpx.Request` or `httpx.Response`, or one that tests for those classes with `isinstance`, switches to `httpx2.Request` or `httpx2.Response`. The exception attributes concerned are `APIStatusError.response` and `APIConnectionError.request`.